**A conversation about oversight, from an engineer's first week with Claude Managed Agents**

*New engineer:* We use Claude Managed Agents, which I know is in beta. How do I learn that a session needs me?

*Lead:* Three webhooks cover that. `session.status_idled` arrives every time a session goes idle, whether it is waiting for approval or idle for some other reason. `session.budget_reached` means that the session reached a budget, and `session.status_terminated` means that it terminated. Verify the signature on every delivery.

*New engineer:* Once I get one, where do I see what the agent did?

*Lead:* Open the session viewer in the Claude Console.

*New engineer:* What if I only care about tool calls that the server stopped?

*Lead:* Read `evaluated_permission`. It appears on `agent.tool_use`, `agent.mcp_tool_use`, and `agent.custom_tool_use` events, and it shows the calls the server denied or paused. Our Java service sees it as `evaluatedPermission`, which is also the PHP spelling. C# and Go use `EvaluatedPermission`. In a multiagent session, list each thread's events too.

*New engineer:* Some of our sessions are very long. Does somebody read all of that?

*Lead:* No person could, which is the reason for an offline reviewer. It is an optional job that we run, separate from the sessions it examines. It takes the events once they are written and has Claude read them, and the review flags behavior beyond what we granted the agent.

*New engineer:* Do I write it from nothing?

*Lead:* Begin with the security review recipe in the Claude Cookbook, `managed-agents-cma-agent-security-review`. It has a review prompt, setup steps, and working code.